Bot-based transcription, recording and AI analysis of Zoom meetings call for real-time media events, according to the Zoom plugin for Claude. The skill sequence for that work is `zoom-rest-api` followed by `rtms`, the plugin's skill for Zoom RTMS. Within the plugin's guide to retrieving meeting details and subscribing to events, this combination carries the label Pattern 4.